Setting up a new skill's structure, packaging it as a .skill file and following general best practices for building skills are tasks for the `skill-creator` skill. Work particular to PowerPoint, such as reading a template's layouts and placeholders, sits elsewhere. That division is how ppt-template-creator operates in Anthropic's anthropics/financial-services GitHub repository: it concentrates on PPT-specific patterns and hands initialization, packaging and general guidance to `skill-creator`.